**Viewing test coverage for the Browser Use Demo**

To see in a browser how much code the tests exercise, a developer working on the Browser Use Demo in Anthropic's claude-quickstarts repository opens `htmlcov/index.html`. That coverage report is produced by this command:

```bash
pytest tests/ --cov=browser_tools_api_demo --cov-report=html
```

Dropping both coverage flags leaves the plain command that runs the demo's whole test suite without the report:

```bash
pytest tests/
```